**Q: I'm new to shipping code. Any advice on getting the most out of `/deploy-checklist`? Do I need it for small, boring deploys too?**

The skill, part of the Engineering plugin in Anthropic's knowledge-work-plugins repository, offers three tips, and the first answers your second question: run it before every deploy, even routine ones, because checklists prevent the "I forgot to..." moments. Its second tip is to customize once and reuse; in the skill's words, "Tell me your stack and I'll remember your deploy process." The third is to include rollback criteria, meaning the conditions under which you would undo the release, and to decide on them before you deploy, not during the deploy.